No Opus, Sonnet or Haiku model, Claude Opus 5.6 included, can supply guidance when Claude Fable 5.1 or Claude Mythos 5.1 is doing the task. A developer who wants mid-generation advice for either of these executors chooses among four model IDs: `claude-fable-5-2`, `claude-mythos-5-2`, `claude-fable-5-1` and `claude-mythos-5-1`. The chosen ID goes in the `model` field of the advisor tool definition (type `advisor_20260301`, in beta on the Messages API), and any other value is refused with `400 invalid_request_error`.